Late on a deadline night, a newsroom editor named Oleksandr finds that Claude is failing for him and for three reporters nearby. He has been scrolling social media to see whether strangers are complaining too, and he wants a dependable answer about how widespread the trouble is and whether a fix is underway.

The place to look is status.claude.com, Claude's status page. It lists confirmed service incidents, which are disruptions where Claude is unavailable or significantly degraded for all or most users. For any active incident, the page gives real-time updates on scope, impact, and resolution progress. One exception applies: capacity issues, which come with a message about "unexpected capacity constraints," do not appear there because they are normal load management. Oleksandr opens the page and follows the resolution updates while his reporters keep writing.